**Verifying and parsing a Managed Agents webhook in Go**

A webhook handler for Claude Managed Agents has two jobs before it acts: checking the request's signature and turning the body into an event. The Go SDK covers both in a single beta call, using `ANTHROPIC_WEBHOOK_SIGNING_KEY` for the signature check. Hand the raw body (`rawBody`) and the headers of request `r` to `client.Beta.Webhooks.Unwrap`, then branch on the `Data.Type` of what comes back.

```go
event, err := client.Beta.Webhooks.Unwrap(rawBody, r.Header)
if err != nil {
    fmt.Println("webhook not processed:", err)
    return
}
switch event.Data.Type {
default:
    fmt.Println("received", event.Data.Type)
}
```